# The Claude for Legal contributor agreement: the basic exchange

Claude for Legal is a project owned and managed by Anthropic, PBC. Its GitHub repository, anthropics/claude-for-legal, includes a file named CLA.md, which holds the Individual Contributor License Agreement v2.2. The agreement refers to Anthropic, PBC as the "Company," and it uses "Contribution" for original work that a person or entity intentionally submits for inclusion in, or documentation of, the Company's products.

The stated purpose is to clarify the intellectual property license that comes with Contributions from any person or entity. To that end, Anthropic must have a signed Contributor License Agreement (CLA) on file from each Contributor. According to the agreement, the arrangement protects the Contributor as well as Anthropic and its users.

The terms work as an exchange. On one side, the Contributor accepts conditions that apply to both present and future Contributions submitted to Anthropic. Among them is the copyright license in section 2, which goes to Anthropic and to recipients of software that Anthropic distributes. That license is perpetual, worldwide, non-exclusive, no-charge, royalty-free and irrevocable, and it permits the licensees to reproduce, prepare derivative works of, publicly display, publicly perform, sublicense and distribute the Contributions and such derivative works.

On the other side, Anthropic makes a commitment: it "shall not use Your Contributions in a way that is contrary to the public benefit or inconsistent with its bylaws in effect at the time of the Contribution."

What the Contributor grants is a license. Apart from that license to Anthropic and to recipients of its software, the Contributor reserves all right, title, and interest in the Contributions. The agreement also says that it does not change a Contributor's rights to use their own Contributions for any other purpose.